Last month Sofia, a QA analyst, had Claude audit flaky tests a single time on a chosen date. Another release is coming, she wants the same audit next Friday, and the entry in her list is switched off.

That state is expected. A Claude Code cloud scheduled task (research preview; Pro, Max, Ultra, Team and Enterprise plans) with a one-off schedule runs once at a set timestamp, then turns itself off, and the web UI marks it **Completed**. Sofia doesn't have to write the task again. She reuses it like this:

1. Open the task's edit dialog on the web.
2. Select **One-time** or **Once**, whichever label the dialog shows.
3. Set a new date and time in her local time zone.
4. Save.

After Friday's run, the task will turn itself off again.